**When a Claude Tag credential update must carry the secret**

Broadening the requests that a Bundle credential matches requires sending its secret with the update, and so does changing any other field inside `auth`. The secret goes in the `auth` field, which the C# and Go SDKs name `Auth`. Without it, the Claude Tag API (a beta restricted to Claude Enterprise organizations) rejects the update with status `400`, and you resend it with the secret included. The error code to look for is `credential_auth_required`.